**Q: I'm adding prompt support to my MCP client. When I fetch a prompt over Streamable HTTP, does the header get the prompt's name or its arguments?**

It gets the name. In SEP-2243, the Model Context Protocol (MCP) proposal created on 2026-02-04, a `prompts/get` request copies `params.name` into the `Mcp-Name` header and sets `Mcp-Method` to `prompts/get`:

```http
POST /mcp HTTP/1.1
Content-Type: application/json
Mcp-Session-Id: 1f3a4b5c-6d7e-8f9a-0b1c-2d3e4f5a6b7c
Mcp-Method: prompts/get
Mcp-Name: code_review

{
  "jsonrpc": "2.0",
  "id": 3,
  "method": "prompts/get",
  "params": {
    "name": "code_review",
    "arguments": {
      "language": "python"
    }
  }
}
```

In this request, `code_review` appears in both places, and the `language` argument appears only in the body. SEP-2243 is Final, so any later revisions are found in the current MCP specification and changelog.